**Q: Monorepo. Our `.claude-plugin` folder sits under `tools/claude`, not the root, and we want a specific branch. Possible with Claude Desktop on 3P?**

Yes. A plugin marketplace entry with a git source has a field for each need. Set `path` to the subdirectory that holds `.claude-plugin`, which is necessary only when that folder isn't at the repository root. Set `ref` to a branch, a tag, or a full 40-character commit SHA.

```json
{
  "source": "github",
  "repo": "acme-corp/monorepo",
  "ref": "release",
  "path": "tools/claude"
}
```

With a branch or tag in `ref`, the marketplace follows that branch or tag, and without `ref` it follows the default branch. A full commit SHA pins the marketplace, which sets exactly which version devices get.